The tres-wallets-upload skill of the TRES Finance plugin for Claude Code opens with an execution rule that calls the skill "a strict sequential checklist". Claude is told to follow every step in the exact order written, without skipping, merging or reordering any, and to verify that the current step is fully complete before starting the next. Steps involving API calls, namely the schema fetch, the existing-wallet check and the batch mutation, are mandatory and may not be dropped to save time or because results seem obvious.